`org_claude_code_managed_settings_assignment_deactivated` is recorded by the Claude Compliance API when a group that had a Claude Code managed-settings profile assigned to it is deleted. The consequence is that the profile no longer applies through that group. The trigger is the deletion of the group; deletion of a profile has its own type, `org_claude_code_managed_settings_profile_deleted`. Both types are listed by `GET /v1/compliance/activities`.